**Four mistaken beliefs about speeding up Claude API calls through the prompt**

**"Removing redundant text can't hurt, so it counts as a win."** A prompt edit made for latency has the same status as any other latency change: it is a proposal. It becomes a win when the project's eval confirms that quality held and a timing measurement on that workload confirms a shorter wait. Without an eval, timings carry the label "quality not checked".

**"Finding out whether my prompt is bloated means paying for an audit."** The `/claude-api prompt-audit` subcommand does include billed checks, and it can generate a full report and a diff. A quick answer on whether a prompt could be shorter or cleaner uses only its read-only pattern review, which is unbilled.

**"Shortening and rewording are one optimization."** Latency work on the Claude API separates them by lever, that is, by the type of change and the part of the wait it affects. A shorter prompt is an input-tokens change. Rewording, once the model and effort are decided, is an output-tokens change. Rewording also has limits: it reduces the wait in some places and can't in others, so check which holds for your code before investing in it.

**"Wording experiments can start at any time."** `/claude-api hillclimb` with the goal "Cut latency" automates those experiments by trying wordings against the project's eval. It fits the stage where model and effort level are settled and wording is the remaining work. It also depends on a runnable eval; a project that lacks one should deal with that first, and `/claude-api build-eval` is the subcommand offered for it.